**Finding usage that has no value for a project tag**

*We tag projects with `cost_code`, and I'd love to see the spend that slipped through untagged. Is there some "is empty" filter in the Usage and Cost Analytics API?*

Yes. In the project tag beta (header `analytics-usage-cost-2026-08-24`), add an empty entry for the key:

```
tags[claude_project][cost_code][]=
```

With the SDK or the `ant` CLI, pass an empty string as the value. The JSON shape is:

```json
{"claude_project": {"cost_code": [""]}}
```

Check the key name carefully. If your organization hasn't created the key, an empty entry matches all usage, so a misspelled key would make everything look untagged. A filter with an actual value on such a key does the opposite and matches nothing.